# The Zoom Video SDK as a Tree of Singletons

The partner-built Zoom plugin in the `anthropics/knowledge-work-plugins` repository includes a Video SDK skill. Its Windows guide on the singleton hierarchy describes the Zoom Video SDK as a service locator: a tree of singletons that an application walks from one root object down to the feature it needs. In the guide's words, "You don't construct objects; you traverse to them."

The tree is five levels deep. Level 0 is a global factory function, `CreateZoomVideoSDKObj()`, which returns the root pointer, an `IZoomVideoSDK*`. Everything else is reached from that pointer.

At Level 1, the root handles the session lifecycle directly. `initialize(params)` and `leaveSession(end)` both return `ZoomVideoSDKErrors`. `joinSession(context)` and `getSessionInfo()` both return an `IZoomVideoSDKSession*`. `addListener(delegate)` returns void, and `isInSession()` returns a bool.

The root also hands out helpers, which are objects that each cover one feature area. The ten core helpers control your own streams, and each has a getter on `IZoomVideoSDK`: `getVideoHelper()`, `getAudioHelper()`, `getShareHelper()`, `getChatHelper()`, `getUserHelper()`, `getRecordingHelper()`, `getCmdChannel()`, `getLiveStreamHelper()`, `getPhoneHelper()` and `getLiveTranscriptionHelper()`.

Turning on the camera shows the pattern in one line. Here `sdk` is the root object:

```cpp
sdk->getVideoHelper()->startVideo()
```

The application never creates an `IZoomVideoSDKVideoHelper`. It asks the root for the helper and calls the method on what comes back.